**Q: From the CLI, what has to be in a user profile create request so the profile comes out already marked for ZDR?**

Two additions do it: the `platform-efs-attestation-2026-11-05` beta and the `policy_attestations` field. With both in the create request, Claude Platform creates the user profile and marks the end customer as eligible in one step. In the CLI, and likewise in the SDK, call the beta create method and pass the beta.

Don't let the `efs` in the beta name put you off. The beta and `policy_attestations` are the same for zero data retention (ZDR) as for Enterprise Frontier Safeguards (EFS). If you later move this into SDK code, the field is `policyAttestations` in Java and PHP and `PolicyAttestations` in C# and Go.